Members of a Claude Team or Enterprise organization can get plugins beyond the ones their Owners provide, as long as the organization lets members create skills, because that one setting covers both. A member can point to a marketplace by its URL, upload a file, or choose **Create a plugin** or **Create with Claude**. All four choices are found under **Add** on the member's own plugins page, claude.ai/customize/plugins/yours.